**Clearing tool results or summarizing the conversation**

A long conversation with Claude can be trimmed in two ways. Removing particular tool results on the client side is context editing. Having the server summarize the full conversation automatically as it nears the context window limit is compaction. Each of these Claude API features works alongside a third, the memory tool, through which Claude writes information to files under `/memories` in storage your application controls and reads it back on demand instead of holding everything in the context window.